`RegisterKey` and `DisableKey` are the Claude Platform on AWS IAM actions that add and remove customer-managed encryption key (CMEK) registrations. Their names begin with `Register` and `Disable`, so the `Create*`, `Update*`, and `Delete*` wildcards match neither of them. Blocking all write routes under `/v1/organizations/external_keys` requires denying `RegisterKey`, `UpdateKey`, and `DisableKey` in the `aws-external-anthropic` namespace.